**Do I have to write a check that a worker is up before creating sessions? I'd expect session creation to error out when nothing is listening on a self-hosted environment.**

A missing worker doesn't fail the session. In Claude Managed Agents (beta), a `self_hosted` environment acts as a work queue, and a session that targets it waits there until an environment worker (the process you run on your infrastructure) claims it. With no worker connected, the session stays queued.

The consequence is that an idle session can simply mean nobody is serving the queue. To see whether a worker is connected, read the queue stats with the Python SDK on the Claude API and look for a value of at least 1:

```python
stats = client.beta.environments.work.stats(environment_id)
print(f"workers_polling={stats.workers_polling}")
```